**What happens when I exceed a Managed Agents rate limit, and do I need my own retry code?**

*First time building on this, and I'd like to know what failure looks like before it bites me.*

Claude Managed Agents (beta) responds with HTTP 429, and the inner `error.type` in the JSON body is `rate_limit_error`. The response also carries a `retry-after` header that gives the number of seconds to wait before retrying. If you call the API through the Anthropic SDK, it reads `retry-after` and retries automatically, so you don't have to parse the header yourself. With raw HTTP, handle it in your own code: on a 429, read `retry-after`, wait that many seconds, then send the request again.